**`jq` and `chmod +x` for Claude Code hook scripts**

`jq` is a tool that Claude Code hook scripts can use to parse their JSON input. The error "jq: command not found" has two fixes: install `jq`, or do the JSON parsing in Python or Node.js. `chmod +x` solves a separate problem, a hook script that isn't running at all, by making the file executable:

```bash
chmod +x ./my-hook.sh
```